**Finding out why an overnight job stopped**

Each night, Amara's batch system runs hundreds of agent jobs. Some finish their work and others stop early, and she tells them apart by searching the final text for phrases that sound complete.

Version 0.2.91 of the Claude Agent SDK for TypeScript added a `terminal_reason` field to result messages. It exposes why the query loop terminated, with values such as `completed`, `aborted_tools`, `max_turns` and `blocking_limit`. Amara can group her jobs by this field and review the `max_turns` ones separately from the `completed` ones. The field is optional and those four values are not the full list, so her code should handle both a missing value and an unfamiliar one.

The same version added `'auto'` to the public `PermissionMode` type, so TypeScript code can use that permission mode as a typed value.